Diego already times his ordinary Claude requests and now wants the same view of a hosted agent's session. Before following the Python tutorial he found, he checks what extra he needs.

Tracing a Managed Agents session in the Claude Cookbook OpenTelemetry notebook (October 13, 2026) has requirements beyond API credentials. It needs Managed Agents beta access and assumes familiarity with Managed Agents basics. Running that part creates a cloud environment and one short session. The Managed Agents calls use this beta header value:

```python
BETAS = ["managed-agents-2026-04-01"]
```

The Python SDK's spans (timed steps) for the session reach Diego through his own exporter. The span for each Managed Agents turn comes from the Claude API instead, on the Claude API only, through a destination registered in the Console. Both halves of tracing were also in beta at that date, so span names and attributes can change between versions.